`git.max_concurrent_transfers` applies per server in self-hosted Claude Managed Agents: it is the most Git requests that one server carries at the same time. The default value is `32`, and the lowest accepted value is `1`. The setting measures a number of simultaneous requests, and its environment variable is `CMA_GIT__MAX_CONCURRENT_TRANSFERS`.